Half a lesson plan nearly went out to a whole class. A school's teaching assistant app sends long handouts through a tool, and this one ended mid-sentence, yet the Zod schema accepted it.

A truncated tool input can still pass schema validation, so the streaming tool runner in the TypeScript SDK (`client.beta.messages.toolRunner`, `stream: true`) needs a check on `stop_reason`. When a turn contains a `tool_use` block and its stop reason is neither `tool_use` nor `pause_turn`, for example `max_tokens`, the code stops before the runner executes the tool.

```typescript
class TruncatedToolInput extends Error {}

for await (const messageStream of runner) {
  const message = await messageStream.finalMessage();
  const hasToolUse = message.content.some((b) => b.type === "tool_use");
  if (hasToolUse && message.stop_reason !== "tool_use" && message.stop_reason !== "pause_turn") {
    throw new TruncatedToolInput(`tool input cut off by ${message.stop_reason}`);
  }
}
```

Any surrounding retry logic rethrows this custom error without re-issuing the turn. SDK releases before 0.121.0 run that turn's tools unless the loop stops.